A device vendor is offered a contract: pay a software distributor according to how many copies the vendor ships, and the distributor gives customers patent protection as long as they never modify the code.

Section 11 of the GNU General Public License v3.0, reproduced for FFmpeg 7.0.2 in anthropics/skills' THIRD_PARTY_NOTICES.md, calls a patent license "discriminatory" if it leaves out, prohibits, or is conditioned on the non-exercise of rights the License specifically grants. The vendor may not convey a covered work while party to an arrangement in which it pays a third-party software distributor based on the extent of its conveying, and that distributor grants recipients a discriminatory patent license tied to the conveyed copies (or copies made from them) or primarily to specific products or compilations containing the work. The exception is an arrangement entered into, or patent license granted, prior to 28 March 2007.